When an Etsy buyer gets files instead of a parcel, as with a planner, SVG, pattern, template or printable, the listing can be created with clear file details and without shipping. The Claude marketplace plugin Create Listing for Etsy covers these digital downloads with its digital-listing skill.